**Q: I already ran `gcloud auth login`. That covers all the authentication for Claude on Google Cloud, right?**

It covers only one of two sign-ins for Claude Models on Google Cloud (Anthropic managed). `gcloud auth login`, or `gcloud init`, is the gcloud CLI's own login. You need it to run the command that grants your account the IAM role `roles/claude.user` on the project.

The SDK client uses something else, Application Default Credentials (ADC), and ADC has a separate sign-in that comes after the role grant. For local development, the two commands are:

```bash
# The gcloud CLI's own login, needed for the role grant
gcloud auth login

# Application Default Credentials, used by the SDK client
gcloud auth application-default login
```